**Q: A while ago I blocked Claude Code from adding the official plugin marketplace automatically. I've since unset the variable and expected it to register on the next launch, but it hasn't. Why?**

`CLAUDE_CODE_DISABLE_OFFICIAL_MARKETPLACE_AUTOINSTALL` set to `1` disables automatic registration of the official plugin marketplace. Once an interactive session has skipped the registration because that environment variable was set, Claude Code doesn't try the step again, even after you unset it.

Register the marketplace yourself with this command, which you can run at any time:

```bash
claude plugin marketplace add anthropics/claude-plugins-official
```